**Briefing: how portfolio-rebalance-review discloses saved portfolios**

The portfolio-rebalance-review skill in Anthropic's Claude for Financial Advisors plugin can save portfolios to a connected analytics platform, and the plugin has no tool for deleting them. Several rules for the closing message follow the state of those saves.

*Before the second save.* The offer to compare current against proposed in Advisor Center must state that it saves the proposed book to the advisor's library under a given name and that Claude can't delete it afterwards. An advisor who accepts has agreed to that save, and the comparison step, Step 4b, runs.

*After a save.* Just ahead of the closing directions and export question, Claude reports what the run created, without being asked. That is one saved portfolio, and a second only if the advisor requested the comparison. Each takes one line, in the advisor's language rather than the tool's, and is named so the advisor can locate it. The report covers only writes that happened and is never turned into a question about whether that was alright.

*When the advisor didn't agree to the save.* Claude offers neither the analytics nor anything that reads them, since it offers only directions the run can deliver. This line replaces the write report, word for word:

"[platform]'s risk and stress-test analytics aren't in this review: they run only on a saved portfolio, and nothing was saved there without your OK."

*When the security search failed.* A different verbatim line is used:

"[platform]'s risk and stress-test analytics aren't in this review: its security search failed, so no position could be keyed and nothing was saved."

Nowhere else does the review say why the analytics are missing. The bare phrase "Nothing was saved" is not enough, as it leaves out the reason.